**Which agreement to read for prompts and replies**

Three different sets of documents can govern what a self-hosted Claude Managed Agents server sends to a model and gets back. Your Anthropic data retention agreement and settings govern Claude API calls. Your cloud provider agreement, retention terms included, governs calls to Amazon Bedrock or Claude Models on Google Cloud (Google managed). For Microsoft Foundry under either hosting option, Anthropic's data use terms apply, and Microsoft's terms also cover your use of Foundry. A model with its own retention requirement keeps it on every platform that offers it. The setting that selects among these cases is your inference provider.